Aiko is reviewing her organization's Claude API setup. She knows that one federation rule was set to cover every workspace, yet the list she retrieved for that rule does not reflect the organization-wide setting.

This is how the List Federation Rule Workspaces endpoint (`GET /v1/organizations/federation_rules/{federation_rule_id}/workspaces`) behaves. It returns only explicit per-workspace enablements. A rule can also reach workspaces through two fields of its own: `applies_to_all_workspaces`, or a legacy single `workspace_id`. For rules that use either one, those fields must be checked on the federation rule itself. To get the full picture, Aiko looks at both fields on the rule and combines them with the endpoint's list, which she fetches with an OAuth access token that has the `org:admin` scope.